**Launch directory versus current directory in a status line**

When the working directory moves partway through a Claude Code session, the place Claude Code started and the place it is now can be two different paths. The status line, a bar that shows what your script prints from JSON received on stdin, can display either one. The launch location is `workspace.project_dir`. The present location is available under two names with identical values, `cwd` and `workspace.current_dir`; pick `workspace.current_dir`, since it keeps your script consistent with `workspace.project_dir`.

```json
{
  "workspace": {
    "current_dir": "/current/working/directory",
    "project_dir": "/original/project/directory"
  }
}
```